**How to confirm that a Helm-deployed MCP tunnel works**

MCP tunnels on Claude Platform, which are in research preview, let Claude reach MCP servers that your Kubernetes cluster can reach. After `helm install` finishes, test the whole path from Anthropic's side by using a tunnel URL in a Managed Agent session or in a Messages API request.

The URL has the shape `https://<route>.<your-tunnel-domain>/<path>`. The `<route>` part is one of the keys under `gateway.config.routes` in `values.yaml`, and `<path>` is wherever the upstream MCP server serves its endpoint. For Anthropic's sample MCP server, configured with the route `echo: http://hello-mcp:9000`, the address is `https://echo.<your-tunnel-domain>/mcp`.

When the request fails, read the logs of the two containers, `mcp-proxy` and `cloudflared`:

```bash
kubectl -n mcp-tunnel logs deploy/mcp-tunnel -c mcp-proxy
kubectl -n mcp-tunnel logs deploy/mcp-tunnel -c cloudflared
```

For more control over what the proxy does, edit the fields under `gateway.config.*`, which the chart copies through to the proxy's configuration file. Operators commonly adjust `log_level`, `upstream.allowed_ips` and `upstream.tls`. Three fields are exceptions: the chart always supplies `listen_addr`, `tls.cert_file` and `tls.key_file` itself, so a value written for them in `gateway.config` changes nothing.

If you have turned on egress restriction with `networkPolicy.egress.enabled: true`, also check that `networkPolicy.egress.mcpServers` holds pod label selectors or CIDR ranges that cover the upstream server being tested. The traffic from cloudflared to the tunnel edge has its own allowance, `networkPolicy.egress.cloudflaredEgressCIDRs`. Ingress to the proxy pod is already denied by default through `networkPolicy.ingress.enabled: true`.